# Design note: access that the runner's credentials don't provide

When planning a Claude Code self-hosted environment (public beta, Team and Enterprise plans), it is easy to assume that a credential on the runner or in the session settles every question of GitHub access. Two parts of a deployment work differently and need their own lines in the plan.

## Claude Tag channels

A successful clone on the runner says nothing about whether Claude can add a github.com repository to a Claude Tag channel session. The channel's access comes from GitHub settings and Claude organization settings, and the runner's git credentials play no part in it. Setup involves up to three roles, so assign them early:

| Step | Who or where |
|---|---|
| Install the Claude GitHub App with the repository included | On the GitHub organization or account that owns the repository |
| Link the GitHub organization to the Claude organization | A Claude organization Owner who also owns the GitHub organization |
| Grant the repository to the channel | A Claude organization Owner, or a holder of the Claude Tag Admin permission |

After those steps, a user opens a new thread in the channel and names the repository in the opening message.

## A self-hosted Agent Proxy

Putting runners behind a self-hosted Agent Proxy changes two assumptions. The first concerns tokens. The usual way to authenticate a GitHub CLI installed in the runner image is a per-session `GH_TOKEN`, but behind the Agent Proxy that token gives `gh` no access to github.com. A design that depends on it for pull requests has to be revisited. The second concerns certificates: the runner must additionally trust the CAs of the proxy, so include them in the runner's trust setup.